# Troubleshooting: the README `Advice` block from `claude plugin validate` keeps appearing

**Symptom.** On Claude Code v2.1.295 or later, `claude plugin validate` prints a block headed `Advice (does not change the verdict)`.

**Meaning.** A plugin's README lacks a line that installs the plugin from a marketplace. The block isn't an error or a warning, so it can't fail a run. It suggests a line to add, and it disappears once you paste that line into the named README and validate again.

**Cause 1: the pasted line still says `<owner>/<repo>`.** A line with this placeholder doesn't clear the advice. The fix depends on what you validated.

- *The plugin's own directory, where the marketplace lists the plugin from a directory inside its own:* validate the marketplace's directory instead.
- *The plugin's own directory, where the marketplace lists the plugin from elsewhere, such as a GitHub repository:* fill in `<owner>/<repo>` yourself.
- *The marketplace's directory:* Claude Code takes the source from the `origin` remote of the `.git` directory at the top of that directory. When it can't use that remote, for example because none exists, replace the placeholder with your marketplace's source by hand.

**Cause 2: your own install line isn't in a recognized form.** A line counts when `plugin install`, or the short form `plugin i`, is followed on the same line by `<plugin>@<marketplace>` or by the plugin's name and `--marketplace <source>`. The `/plugin` and `claude plugin` spellings both qualify. Either of these lines clears the advice for `deploy-helper`:

```text
/plugin install deploy-helper@acme-tools
/plugin install deploy-helper --marketplace acme/tools
```

The second form works in one step on Claude Code 2.1.275 or later. A command broken across two lines of the README doesn't meet the same-line condition.